**I'm new to this. If Claude itself issues the sign-in assertion for auto-connect, can my service just trust whatever user address is in it?**

Not in every case. Enterprise Managed Auth, which Claude calls auto-connect and provides on Team and Enterprise plans, has two kinds of identity assertion (the signed JWT your authorization server validates): identity provider-issued and Claude-issued. For a Claude-issued assertion, your authorization server must refuse it when two conditions hold together: your service hasn't verified the address, and the address is on a domain that the customer's workspace, their tenant in your product, hasn't verified. If your connector accepts Claude-issued assertions, build a test with an unverified address on an unverified domain and confirm before launch that the server refuses it.